**Allowing a domain and its subdomains in the MCP Inspector's `Host` check**

To let the MCP Inspector web backend accept `example.com` together with its subdomains in the `Host` header, write the name with a leading dot, `.example.com`, in the `MCP_INSPECTOR_ALLOWED_HOSTS` environment variable. A wildcard form like `*.example.com` does not work: the backend drops it and warns. The same happens to entries with a scheme (`https://example.com`), a port (`example.com:8080`), a path, or whitespace. Leaving the port out loses nothing, because the host check ignores ports.